**Session budgets, the advisor tool and sandbox memory: C# SDK release dates**

Configuring web search for Managed Agents and using self-hosted sandbox memory from the Anthropic C# SDK date to 2026-08-19, when version 12.42.0 shipped. Earlier that month the SDK had gained the ability to load skills automatically from GitHub, pin the inference location, use the advisor tool and set session budgets. Those four arrived on 2026-08-07 in version 12.40.0.